**Q: Suppose a new risk surfaces mid-trial. What kinds of fixes does the protocol template in Anthropic's clinical-trial-protocol skill suggest considering?**

Under 8.4.1, `FDA-Clinical-Protocol-Template.md` (anthropics/healthcare repository) gives five examples of corrective actions or changes that might need to be considered in response to an unanticipated problem. A study might modify its inclusion or exclusion criteria to mitigate the newly identified risks, or implement additional safety monitoring procedures. It might suspend enrollment of new participants or halt study procedures for those already enrolled. Informed consent documents could be modified to describe the newly recognized risks. Finally, previously enrolled participants could be given additional information about those risks.